In Anthropic's Clinical Trial Forecast skill, the copy-editing prompt `copyedit_section.md` names two faults for Claude to fix: prose that is too terse, and paragraphs that are walls of text. Every long paragraph is to be broken into paragraphs of 2–4 sentences. Each of them makes one point and opens with a plain-language sentence that says what the paragraph establishes. Terse fragments and stacked parentheticals are to become full sentences that say what the fact means for the forecast, and citations stay in their bracket form at the end of the sentence.